The GEO/SRA data acquisition workflow in the nextflow-development skill of Anthropic's bio-research plugin fetches raw sequencing data from NCBI GEO/SRA for use in nf-core pipelines. It is intended for three situations: reanalyzing datasets that have already been published, validating findings, and comparing results against public cohorts. Its overview uses the example request "Find differentially expressed genes in GSE309891 (drug-treated vs control)".